**Early start of new Code sessions**

New Code sessions in a folder on the computer gained an earlier start in Claude Desktop v19.28495.1 (2026-12-15), for third-party (3P) deployments: they can start while the person types. The consequence concerns trusted folders. Once such a session has started in a trusted folder, that folder's hooks and MCP servers run, even if the person never sends anything.